"How do I let it select several songs at once, then open the context menu?" asks a developer automating a web music library. His handler knows only a plain click.

Claude's browser use tool (`browser_toolset_20260801`), which runs against a browser your application operates, declares five click members: `left_click`, `right_click`, `middle_click`, `double_click`, and `triple_click`. All five take the same input. `target` is a `Target`, meaning either a coordinate or an element reference. `modifiers` is optional and names a chord held down during the click, for example `"shift"` or `"ctrl+shift"`. `tab_id` is optional and defaults to the active tab.

For the library, Claude can call `left_click` with `modifiers` set to `"shift"` and then `right_click` on a track. To grab a whole line of a playlist description, `triple_click` fits, since it typically selects a line or paragraph. His executor has to hold the chord while it clicks.